**Create and edit files setting**

**Create and edit files** is a setting to check when Claude doesn't use the Claude Science plugins (beta). On a Pro, Max, or Ultra plan, it's in **Settings > Capabilities** and should be on. Some accounts show it under another name, **Code execution and file creation**. On Team and Enterprise plans, the setting is controlled by an Owner of the organization.